**`javascript_exec` in the browser use tool**

`javascript_exec` is an optional member of the Claude API's `browser_toolset_20260801`, disabled by default. It runs the JavaScript that Claude supplies in `text` in the context of the page, and it returns the value of the last expression as text. What Claude writes is an expression, not a `return` statement. Your application executes the code in its own browser, once the member is turned on:

```json
{
  "type": "browser_toolset_20260801",
  "configs": { "javascript_exec": { "enabled": true } }
}
```